A freelance developer maintains a recipe-planning app backed by self-hosted Claude Managed Agents on Docker Compose, and habitually does everything in one shell. After restoring a database backup, the plan is to set up the client in that shell, fix some records, and then bring up the remaining services from the same prompt.

That habit causes trouble here. Running `docker compose` in the terminal where the client is pointed at the server would pass the client's variables to the server.

Two terminals keep them apart. The first is for Compose: it starts the server with `docker compose up --build -d cma-server`, and later the rest of the stack with `docker compose up --build -d`. The second is where the developer points the client at the server and corrects the restored records. No `docker compose` command runs in that second terminal.